The fraud-detection skill is the payer-facing fraud, waste and abuse (FWA) tool in Anthropic's Claude for Healthcare plugin, published in the GitHub repository anthropics/healthcare. It takes a claims dump and turns it into investigator-ready referral packets. Its outputs are not a determination of fraud. They describe "indicators consistent with [scheme]" and are rendered only for review by an SIU (special investigations unit). The plugin as a whole is experimental, is provided as-is for evaluation against test or sandbox systems, and should not drive coverage decisions without qualified human review.